**Trusted identity providers from Rust, Java, PHP, C# or Go**

After a merger, a bike-sharing operator has a dock-management service in Rust, a billing backend in PHP and a few C# tools. Its architect needs each team able to audit which identity providers their Claude organization trusts and which workloads may sign in through them.

Workload Identity Federation (WIF) stores this as federation issuers, which register OIDC identity providers, and federation rules, which bind an issuer to a service account. The Admin API accessors in the Claude SDKs are:

| Language | Issuers | Rules |
| --- | --- | --- |
| C#, Go | `client.Organization.Federation.Issuers` | `client.Organization.Federation.Rules` |
| Java, Rust | `client.organization().federation().issuers()` | `client.organization().federation().rules()` |
| PHP | `$client->organization->federation->issuers` | `$client->organization->federation->rules` |

Each audit tool authenticates with an OAuth access token carrying `org:admin`. That scope covers the entire organization, and Admin API keys won't substitute for it here.